A maker of beehive sensors reads back Claude's repository access and sees `acme/hive-app` in exactly one place, the list of repositories Claude can edit. The developer concludes that deleting that single entry will cut Claude off.

That read can hide a second grant. In the Claude Tag API (beta, for Claude Enterprise organizations only), Get Bundle Repositories shows a repository with write access only in the Bundle's write access list. If a person also gave it read-only access in claude.ai, that grant surfaces in the read-only list only after the repository leaves the write access list.

To revoke both kinds, call Update Bundle Repositories with both lists, neither naming the repository, and keep the other entries:

```json
{
  "repositories": ["acme/dashboard"],
  "read_only_repositories": ["acme/docs"]
}
```

Write access from the session's other Bundles is unaffected by this request.